# Choosing the right form of the Acknowledge Work request

Acknowledge Work is the beta Claude API call that confirms receipt of a queued work item in a self-hosted environment. The first question is whether to send it at all. The pre-built environment worker shipped in the SDKs and CLI already calls the environment work endpoints to orchestrate sessions with self-hosted sandboxes, and developers do not need to invoke them directly.

When a raw request is wanted, the platform decides the URL and the authentication. All three forms are POSTs that carry `anthropic-version: 2026-10-21` and `anthropic-beta: managed-agents-2026-04-01`.

**Direct Claude API.** Send an empty POST to `https://api.anthropic.com/v1/environments/$ENVIRONMENT_ID/work/$WORK_ID/ack` with `Content-Length: 0` and `Authorization: Bearer $ANTHROPIC_API_KEY`.

**Claude Platform on AWS.** The URL is regional: `https://aws-external-anthropic.$AWS_REGION.api.aws/v1/environments/$ENVIRONMENT_ID/work/$WORK_ID/ack`. The curl command signs the request through `--aws-sigv4 "aws:amz:$AWS_REGION:aws-external-anthropic"` and `--user "$AWS_ACCESS_KEY_ID:$AWS_SECRET_ACCESS_KEY"`. Two more headers go with it, `x-amz-security-token: $AWS_SESSION_TOKEN` and `anthropic-workspace-id: $ANTHROPIC_AWS_WORKSPACE_ID`.

**Google Cloud (Anthropic managed).** The project and workspace are part of the URL:

```
https://claude.googleapis.com/v1/projects/$ANTHROPIC_GOOGLE_CLOUD_PROJECT/locations/global/workspaces/$ANTHROPIC_GOOGLE_CLOUD_WORKSPACE_ID/invoke/v1/environments/$ENVIRONMENT_ID/work/$WORK_ID/ack
```

Authentication is `Authorization: Bearer $(gcloud auth application-default print-access-token)`, and the request includes `Content-Length: 0`.

The workspace appears in a different place on each cloud: it travels in a header on AWS and in the path on Google Cloud. The ending `/v1/environments/$ENVIRONMENT_ID/work/$WORK_ID/ack` is identical on all three.